The diff inspector is the third context in the stress-test bakeoff of Anthropic's Claude Code Migration Kit (`prompts/03-stress-test.md`), and it sees everything. The rulebook-following translation and the native translation are first run through `[target formatter]`, so style noise never reaches it. Each difference that remains becomes one row holding the quoted lines from both versions, the rule section it indicts or the gap it exposes, and a verdict with evidence: rulebook right, native right, both defensible, or both wrong.